**Briefing for security leadership: response speed under AI-accelerated offense**

**Background.** Anthropic published "Preparing your security program for AI-accelerated offense" in the week it announced Project Glasswing. The seventh recommendation in the post is to shorten incident response time. Its reasoning is short: exploits can appear within hours of a patch, so a response process that takes days is too slow. Three items under that recommendation concern process and planning.

**Approvals.** Anthropic regards a two-week change-approval cycle for production patches as a security risk in its own right. It extends the point to emergency containment actions, giving three examples: taking a service offline, rotating a credential, and blocking a network path. The advice is to establish emergency change procedures in advance, settling who can authorize these actions and how fast.

**Exercises.** The standard tabletop exercise, as the post describes it, assumes that one critical Common Vulnerability and Exposure (CVE) with a working exploit hits on a Monday. Anthropic says this assumption might be unwise given the improved AI capabilities it is seeing. To stress-test a response properly, it recommends running the version in which five incidents arrive in the same week.

**Metrics.** Teams are advised to instrument dwell time and coverage before anything else. Anthropic singles out these two because they are the metrics that AI automation is best able to move, and because both carry the most weight when exploit windows get shorter.